A developer at a property management company has a public Rust endpoint that receives notifications from Managed Agents and updates a maintenance dashboard. Anyone can post to that URL. She has started writing her own code to tell real deliveries from forged ones and to turn the payload into something usable.

These notifications are webhooks, and the Rust SDK already has a method for checking them among its beta methods:

```rust
let event = client.beta().webhooks().verify(&body, &headers)?;
```

That one call checks the delivery's signature and its timestamp, and it returns the parsed event, so she needs neither hand-written verification nor separate parsing. `body` is the raw request body and `headers` are the request's headers. A client built with `Client::from_env()` takes the secret from `ANTHROPIC_WEBHOOK_SIGNING_KEY`. She can update the dashboard from the returned `event`.